# Code review: a team launch script for Claude Code

**Submitted script**

```bash
#!/bin/bash
export CLAUDE_CODE_EXPERIMENTAL_AGENT_TEAMS=1
claude --add-dir ../platform-guides
```

The author's notes say the script should load the `CLAUDE.md` in `../platform-guides`. The notes also plan a Slack MCP server, list both `Bash` and `Bash(*)` as permission rules, and propose copying the config by hand before each run.

**Comment 1: the `CLAUDE.md` file needs a variable.** Claude Code 2.1.20 (January 27, 2026) added `CLAUDE.md` loading for `--add-dir` directories, with a required setting. Add this line before launching:

```bash
export CLAUDE_CODE_ADDITIONAL_DIRECTORIES_CLAUDE_MD=1
```

**Comment 2: confirm that everyone wants agent teams.** The exported variable enables the multi-agent collaboration feature from 2.1.32 (February 5, 2026). It shipped as a research preview and was flagged as token-intensive.

**Comment 3: the two permission rules duplicate each other.** Version 2.1.20 changed rules like `Bash(*)` to be accepted and treated as equivalent to `Bash`, so one is enough. Tell teammates too that the same release made background agents prompt for tool permissions before launching.

**Comment 4: Slack needs client credentials.** Slack is an example of an MCP server without Dynamic Client Registration support. Version 2.1.30 (February 3, 2026) added pre-configured OAuth client credentials for such servers, supplied with `--client-id` and `--client-secret` on `claude mcp add`.

**Comment 5: check whether the manual copy is needed.** To prevent data loss, 2.1.20 made config backups timestamped and rotated, keeping the 5 most recent. A separate copy matters only if the team wants more history than that.